**Catching weak spots before a recommendation is final**

Logical gaps, weak conclusions and missing analysis can be caught while a case recommendation is still a draft. A learner practicing consulting cases can surface them by pasting the draft into the conversation with Claude and asking three things: whether the reasoning holds, which assumptions have gone untested, and what would strengthen the recommendation. This follow-up, a request for Claude to review the work, comes before the recommendation is finalized.